List Plugin Versions (`GET /v1/organizations/plugins/{plugin_id}/versions`) in the Claude Plugins API accepts two kinds of credential:

- an Admin API key with the `read:plugins` scope or the `read:org_audit` scope
- a Compliance Access Key with the `read:compliance_org_data` scope

The `read:compliance_org_data` scope is accepted only while the Compliance API is enabled. The endpoint exists for Claude Enterprise organizations only, and not for those with HIPAA readiness enabled.